# Troubleshooting a connector request report

These entries cover reports built on `GET /v1/organizations/connector_requests/{directory_connector_id}/requesters`, the Claude API endpoint named List Connector Request Requesters. It is in the beta Connectors API for Claude Enterprise organizations, needs the header `anthropic-beta: ce-connectors-2026-09-16`, and is not offered to Claude Platform (Claude Console) organizations or to organizations with HIPAA readiness enabled.

**The report stops at 20 requests.** The default page size is 20, so the script probably read a single page. Look at `next_page` in the response body. When it contains a token, make another request with that token as the `page` query parameter to get the following entries.

**Rows from several connectors are mixed together.** One call covers one directory connector, but merged results can be separated again. Every entry repeats `directory_connector_id`, the `mcpd_`-prefixed ID that identifies the Connector Request it belongs to. Group on that field.

**It is unclear which decision answered a request.** An entry that has been decided has a `status` of `approved` or `denied`. The decision details sit beside it: `resolution_id` for the decision, `resolved_at` for the time and `resolved_by` for the decider. Entries answered by the same decision share one `resolution_id`, and the `resolution_ids[]` filter (at most 100 values) lists only the requests that those decisions answered.

**A requester is missing or shows up twice.** Only current members' requests are listed. Someone who asked again after a decision gets one entry for each request.